**Showing what a real argument looks like, beyond the schema**

An input schema can state that `order_id` is a string, while a concrete value such as `A-1001` shows what an order id actually looks like. Custom tools on the Claude API can carry such example inputs alongside their schema. In Go, each example is written as a `map[string]any` keyed by property name, and the examples are gathered in a slice that is assigned to the `InputExamples` field of `anthropic.ToolParam`:

```go
InputExamples: []map[string]any{{"order_id": "A-1001"}},
```

The feature uses the regular namespace of the Go SDK rather than the beta one.